Patients booking through a dental clinic's scheduling assistant sometimes see a spinner forever. The logs show the session went quiet, and the backend cannot tell whether the agent is done or waiting for the clinic's own calendar lookup to answer.

Claude Managed Agents puts the answer in the `session.status_idle` event. Its `stop_reason` object explains why the session stopped and what type of further action the user must take:

```json
"stop_reason": {
  "event_ids": [
    "sevt_123"
  ],
  "type": "requires_action"
}
```

The backend should branch on `stop_reason.type` rather than treating every idle alike. With `requires_action`, the session is blocked on a tool event, so the backend sends `user.custom_tool_result` for a custom tool call such as the calendar lookup, or `user.tool_confirmation` for a call awaiting approval, via `POST /v1/sessions/{id}/events`. A session paused at its budget reports `budget_reached` instead, and only a budget update resumes it.